**We block every `Agent` call in Claude Code with a `PreToolUse` hook. Now Claude can't read web pages either. How are those connected?**

Claude launches `web-fetch`, Claude Code's built-in page-reading subagent, through the `Agent` tool. Your hook stops that call, so the page is never fetched.

The fix is to turn the subagent off, after which Claude calls the WebFetch tool itself. The same step suits any setup that relies on Claude making that call directly. Add this to a settings file, or to managed settings for the whole organization:

```json
{
  "permissions": {
    "deny": ["Agent(web-fetch)"]
  }
}
```

If your organization sets `allowManagedPermissionRulesOnly`, an administrator has to add the rule in managed settings.